**Q: `search_mcp_registry`: what goes in, and how much comes back?**

As described in the cowork-plugin-customizer skill (part of the cowork-plugin-management plugin in Anthropic's anthropics/knowledge-work-plugins repository), `search_mcp_registry` searches the MCP directory for available connectors. Its input is an object with a single `keywords` field that holds an array of search terms:

```json
{ "keywords": ["array", "of", "search", "terms"] }
```

A call returns up to 10 results. To look for a chat connector, for example, the keywords the skill lists for its `chat` category would be passed like this:

```json
{ "keywords": ["slack", "teams", "discord"] }
```